Owning both organizations doesn't help a company whose sandbox code uses a key from the one that isn't running the session. What does change the treatment is trust: API keys and access tokens from trusted organizations are not counted as outside credentials, unless the call triggers a Claude Code routine, where the exemption is lost. In the terms of the Claude API restrictions on `limited` networking cloud sandboxes in Claude Managed Agents (beta), an organization other than the session's own is called "another organization".